**`default_workspace_settings` (Compliance API settings update)**

`default_workspace_settings` records that an organization's default workspace setting was changed. It is an entry type in the `updates` array of a `ClaudeOrganizationSettingsUpdated` activity from `GET /v1/compliance/activities`. The `current_value` and `previous_value` fields are optional objects that can be null, and the object contains an optional boolean, `enable_api_keys`, whose default is `true`.

```json
{
  "type": "default_workspace_settings",
  "current_value": {"enable_api_keys": false},
  "previous_value": {"enable_api_keys": true}
}
```